Claude on Google Cloud Vertex AI appears in Anthropic's docs under a longer name: "Claude Models on Google Cloud (Google managed)". The two labels refer to one platform, so availability stated for Vertex AI is availability for the Google managed offering. The words in parentheses matter, because "Claude Models on Google Cloud (Anthropic managed)" is a different offering with a nearly identical title.